When the on-demand security check in Claude Code needs to be adapted to a developer's specific needs, it can be customized. The place to look up the available configuration options is the `anthropics/claude-code-security-review` repository on GitHub. The check being configured is the `/security-review` command, which a developer runs in a Claude Code session to find potential vulnerabilities before committing code.